**Is there a single URL I can bookmark for managing Anthropic-managed Claude in the Google Cloud console?**

Yes: https://console.cloud.google.com/agent-platform/claude-platform. That is the Claude page. When it loads, select your project first, and then select **Anthropic managed** to get to Claude Models on Google Cloud (Anthropic managed).

The page covers three setup tasks. You can enable the two required services there, `claude.googleapis.com` and `anthropic-managed-claude.cloudpartnerservices.goog`. You click **Activate** there to begin setting up the Anthropic organization for the project. And once that organization is active, the button changes to **Open Claude Console**, which is how you get into the Claude Console from then on. Among the predefined IAM roles, opening the Claude Console takes `roles/claude.admin` on the project.